**Planning a key-revocation drill for Claude Enterprise. What happens to search index content that predates our CMEK?**

It doesn't get locked. Content indexed before your customer-managed encryption key (CMEK) took effect is encrypted with Anthropic's key, so revoking your key has no locking effect on it. It remains under Anthropic's key until it's updated or deleted.

When you define "before" for the drill, remember that the key takes effect up to a day after you add it, so the cutoff can fall later than the time you added the key. Chats and project files added or updated after the key took effect are the ones indexed under your key.